**Q: What did Anthropic announce about plugins for Claude Enterprise in December 2026?**

On December 7, 2026, Anthropic posted an entry in the Claude changelog saying that the Plugins page is now available on Claude Enterprise plans. The page gives members of an Enterprise organization one place for everything they add to Claude. On that single Plugins page, a member's own plugins are listed first. The changelog entry is titled "The Plugins page is now available on Enterprise plans", and it lists the product as Claude and the account type as Enterprise.